**Is there a special kind of tool for citable search?**

*First time using tools with the Claude Messages API. I want Claude to query our knowledge base and cite what comes back. I assumed the tool definition needs a citations flag or a special type. Does it?*

It needs neither. Define an ordinary custom tool with a name, a description and an input schema, then pass it in the request's `tools` list:

```json
{
  "name": "search_knowledge_base",
  "description": "Search the company knowledge base for information",
  "input_schema": {
    "type": "object",
    "properties": {
      "query": {"type": "string", "description": "The search query"}
    },
    "required": ["query"]
  }
}
```

The citation setting lives in what the tool returns. Your `tool_result` contains `search_result` blocks, each with a `source`, a `title`, an array of text blocks and `"citations": {"enabled": true}`. Citations are disabled by default, so that last field has to be set explicitly.